**Found `compaction_control` in our agent code. Relevant to the 1.x bump?**

*The person who wrote it has left, and I don't know what it does. We're taking the `anthropic` Python SDK from 0.x to 1.x, and I'd rather not touch what I don't understand.*

It is relevant. In `anthropic` Python SDK code, `compaction_control` marks client-side compaction in the tool runner, and it is one of the signals to review in a 0.x to 1.x upgrade. Find every occurrence:

```bash
rg -n -F 'compaction_control'
```

Add the results to your upgrade checklist and classify them before editing. SDK call sites, tests, docs snippets and notebooks inside your scope get edited, while installed packages and vendored third-party code are never touched. Re-run the search at the end to verify.